Charging a customer twice, or adding the same row to a spreadsheet twice, is what can happen when a side-effecting tool is interrupted by a crash and then executed again. In a TypeScript client for Claude Managed Agents (beta), that second execution is expected behavior: whatever custom tool was in flight at the moment the process died gets another run on restart. The component that does this is the reference custom tool loop. Anyone who adopts it should write tools whose repeated execution is harmless.